A founder who still handles sales himself has a new prospect, a second decision-maker to bring in, and an old deal that went cold months ago. He asks whether Claude can build something for the new deal, include the extra person, and clear away the old one.

The Valuecase App, which connects Claude to a Valuecase workspace of digital sales rooms and onboarding spaces, lists five tools for creating, staffing and archiving spaces:

- `create_space`
- `create_page`
- `create_block`
- `add_space_stakeholder`
- `archive_space`

Going by their names, the first three cover building: the space itself, plus pages and blocks. `add_space_stakeholder` matches his wish to add the second decision-maker, and `archive_space` matches retiring the cold deal. All five appear in the tool list on the Valuecase App's Claude marketplace listing.